**Which failures should stop me from revoking anything while adopting a setup-added CA on a Claude Enterprise MCP tunnel?**

Two checks act as gates, and failing either one means you revoke nothing. The first is `openssl verify`, run with OpenSSL 3, which tests whether the stored certificate authority (CA) signed the stored server certificate. Continue only if it prints `OK`. The second is a fingerprint comparison: you print the install's CA fingerprint, and an Owner compares it with the CA that setup added. If they differ, you replace the CA that setup created. The caution has a reason: once a CA is revoked, requests fail immediately on any install that still uses it, until an Owner adds it again or you replace it.